**The cloud metadata server and self-hosted workers**

The cloud metadata server is one of two things that tool calls must not reach when a self-hosted Claude Managed Agents (beta) worker runs on AWS or Google Cloud. The other is the worker's cloud credentials. With async tools, the agent calls its tools from scripts, and a script whose calls can use those credentials can confirm its own call. Run tool calls in a place that is cut off from both.